**Is there a Claude plugin that looks over a KiCad design before I send it off to be made?**

Yes. PCB Checker for KiCad is a plugin listed in the Claude marketplace on claude.com, and its stated purpose is to check a KiCad PCB (printed circuit board) or schematic before the circuit board is ordered. It covers both kinds of design, so you can use it on the board or on the schematic. According to the listing, Claude runs KiCad's own rule checks, reports what to fix and where, and can export files such as Gerbers and drill files. The listing page has an "Add to Claude" link.